**Fixing `Auto mode needs a newer version of Claude Code`**

`API Error: 400 Auto mode needs a newer version of Claude Code` is resolved in two steps. First, update Claude Code using the steps that match how it was installed. Second, restart Claude Code, or rerun the `claude -p` command that hit the error. There is a separate case on v2.1.345 or later: a gateway may be removing auto mode's server-side check from the request. The API also refuses auto mode requests that lack this check, so on those versions the gateway is the thing to debug.